**When pre-warming is worth it**

Pre-warming the Claude API prompt cache means sending the shared prefix ahead of real traffic so that users don't wait on a cold read. It earns its place when the prefix is long and requests arrive in bursts, separated by quiet spells that outlast the cache entry (five minutes by default). For those gaps, a one-hour cache is the alternative to running a pre-warm timer. If steady traffic already keeps the cache warm, a pre-warm contributes only an extra billed request.